`--hooks-dir <path>` gives the Claude Code self-hosted runner the directory that holds its lifecycle hook scripts. It is unset by default. The same directory can be supplied with the environment variable `SELF_HOSTED_RUNNER_HOOKS_DIR`, and the flag wins if both are set. The runner is the process that executes Claude Code cloud sessions on your own hosts in a self-hosted environment, which is in public beta on Team and Enterprise plans.

```bash
claude self-hosted-runner --environment-secret-file /etc/runner/secret \
  --hooks-dir /etc/runner/hooks
```